An electrician reads that a conveyor seized overnight. If the report told him the machine was already secured when nobody had secured it, he could walk up to live equipment. His foreman wants to know how the report words such warnings.

The morning-plant-pulse skill in the Claude for Manufacturing plugin treats a lockout line as an instruction, not a status. On the page and in any summary or message, it tells Claude to write "lock it out." Claude is never to write "it is locked out" or "keep it locked out" unless a person or a record says that the machine is locked out.

Even when such confirmation exists, the lockout lines stay on the page. With nothing on record for the conveyor, the electrician reads "lock it out," an action still to be taken.